Polling the Claude Compliance API for remote (cloud-run) sessions with new activity takes a narrow request shape. The call to `GET /v1/compliance/apps/sessions/remote` must carry `updated_at.gte` or `updated_at.gt`, and it may add `organization_ids[]` but no further filter. Omitting the bound, or adding a filter such as `user_ids[]` or `project_ids[]`, fails with status 400 and type `invalid_request_error`. These restrictions come with the sort setting `order_by=updated_at`.